Some weeks a podcast network's producers ask Claude why one episode lost listeners, and other weeks they ask for a season-wide comparison. A rigid layout pads the small question and cramps the large one, but with no layout the reports look unrelated.

The flexible form of the template pattern fits cases where adaptation is useful. In the Agent Skill, the `SKILL.md` instructions that Claude reads for the job, the developer offers a default and invites judgment:

````markdown
Here is a sensible default format, but use your best judgment based on the analysis:

```markdown
# [Analysis Title]

## Executive summary
[Overview]

## Key findings
[Adapt sections based on what you discover]

## Recommendations
[Tailor to the specific context]
```

Adjust sections as needed for the specific analysis type.
````

These placeholders set no counts or lengths, and the closing line permits changes to the sections. Output with strict requirements, such as a data format, needs an exact template instead.